**`read:compliance_user_data`**

`read:compliance_user_data` is the scope that opens the user, user-preference (beta), and group-member endpoints of the Claude Compliance API. It is granted on a Compliance Access Key, the credential these endpoints accept. Its counterpart, `read:compliance_org_data`, covers the organization directory and settings endpoints but does not stand in for it: List organization users answers 403 Forbidden to a key that has `read:compliance_org_data` alone. A key intended for enumerating the full directory should be created with both scopes.